**Reference card: SSH and SFTP check for the Claude Desktop older-servers change**

Administrators of Claude for Government and Claude Desktop on third-party (3P) use this check to learn whether an SSH or SFTP server will still accept connections from commands that Claude runs in chats and tasks after support for older encryption ends. Replace the host name and port with your server's values.

```bash
ssh -o "KexAlgorithms=-diffie-hellman-*,mlkem*,sntrup*" -o "HostKeyAlgorithms=-ssh-dss*,ssh-rsa*" -p 22 git.example.com
```

Use the first row that matches the output, and rerun the command after each change.

| Output | What to do |
|---|---|
| `no matching key exchange method found` | Add `ecdh-sha2-nistp521` next to the key exchange methods that the server already has. |
| `no matching host key type found` | Give the server a 384-bit ECDSA host key in addition to its current keys, and update every client that pins the server's fingerprint. When the server's `HostKeyAlgorithms` setting doesn't allow ECDSA, add the new key's type there too, such as `ecdsa-sha2-nistp384`. |
| `REMOTE HOST IDENTIFICATION HAS CHANGED` | Find out whether someone recently added a host key. If nobody did, remove no keys, trust no keys, and contact your security team. If someone did, verify the fingerprint on the server itself before going further. |
| A prompt to trust the server or to enter a password, a successful sign-in, or `Permission denied` followed by sign-in methods such as `(publickey)` | No change is needed for chats and tasks. |

The third row calls for care because the warning has two possible causes. It can follow the addition of a host key, and it can also indicate that someone is intercepting the connection.